A contracts manager has the signed acquisition agreement open to a schedule of landlords and customers whose approval must be obtained, followed by pages of promises to be kept after closing. He needs both turned into trackable entries with dates.

The integration-management skill in Anthropic's claude-for-legal corporate-legal plugin has Claude do this extraction from the purchase agreement (PA) during `--init`. For each entry in the Required Consents schedule, Claude records the counterparty name, contract type and contractual deadline, setting these fields:

```yaml
required_consent: true
pa_deadline: "[YYYY-MM-DD]"
```

Each post-closing obligation becomes a workplan item. Its deadline decides whether it lands in the Day 1, 30, 90 or 180 phase, and it is tagged so that its origin in the agreement stays visible:

```yaml
deadline_basis: "pa-obligation"
```

The other values for `deadline_basis` are `regulatory` and `best-practice`.